**Q: I'm new to the LSEG plugin. Am I right that I have to give `/analyze-bond-basis` both a futures code and a date before it will run?**

A: Only the futures code is required. The `/analyze-bond-basis` command in the partner-built LSEG Financial Analytics Plugin needs a bond future RIC, the identifier of the futures contract. The market data date is optional and defaults to today. The command gives three example RICs: FGBLc1 for the Euro Bund, TYc1 for the US 10Y Note and FFIc1 for the UK Gilt. Its argument hint shows the expected input:

```
argument-hint: "<bond future RIC e.g. FGBLc1>"
```

To look at the Euro Bund basis with today's market data, supplying FGBLc1 alone is enough.